# Stored for 29 days: the data side of batch processing with Claude

Processing a group of Claude Messages requests in the background means the platform has to store data for that work, and the retention period is 29 days. Keeping data for that period is incompatible with zero data retention, abbreviated ZDR. For that reason, the Message Batches API is a Claude Platform feature that is not eligible for ZDR.